The Issuer URL metadata carries OneLogin's identity provider details over to Claude during single sign-on setup. It is downloaded from the SSO tab of the Claude app in OneLogin. The admin then uploads it in the WorkOS setup flow, located in the Claude organization's settings, at the point where the flow prompts for it. Team plans, Enterprise plans, and Console organizations with a parent organization all follow this step.